**When an MCP server's tools appear or disappear**

A tool that a Model Context Protocol (MCP) server listed earlier may be gone later, and a new one may take its place. Server state can shift, an external dependency can change, or the user's permissions can differ, and each of these can add or remove tools. A client that fetched the list once with `tools/list` would then hold an outdated picture. MCP addresses these dynamic environments with its notification system: an opt-in, best-effort stream of server messages that, in protocol version 2026-07-28, a client opens by sending `subscriptions/listen`.